**We want a chat bot that approves requests like "give my team Omar's plugin" and then POSTs the share. Which body does that POST take?**

That POST does not exist. Shares, the records of who a member has given their own plugin to, are read-only in the Claude Enterprise Plugins API. You cannot create, edit or revoke one through it, even with the `write:plugins` scope. The only shares endpoint is `GET /v1/organizations/plugins/{plugin_id}/shares`, and a plugin's owner changes a share in claude.ai.

Your bot can still read the list afterward, but it should not report "access granted" from that alone. A listed share gives access only while that kind of sharing is turned on for your organization in claude.ai.